**Subject Alternative Name on the MCP tunnel server certificate**

The Subject Alternative Name (SAN) of the server certificate that the proxy presents in MCP tunnels on Claude Platform (research preview) must include a DNS name matching `<route>.<tunnel-domain>`. Here `<tunnel-domain>` is the base domain assigned to the tunnel, and `<route>` is a route's subdomain, such as `wiki`. A wildcard entry, `*.<tunnel-domain>`, covers all routes. The rule needs manual attention only for certificates issued through your own PKI.